During a product launch, one analyst at a consumer-goods company was running Claude through long data reviews every day and exhausting even her high-usage seat before the week ended. Her IT administrator wanted a way to give the team more room without moving everyone to a different plan. On the Claude Team plan, Anthropic lets admins purchase additional capacity for their team when power users need more than their seats include. This sits on top of the normal tiers described in Anthropic's January 28, 2026 update: every Team seat already includes more usage than the Pro plan, and premium seats include five times the usage of standard seats. The extra purchase is made by an admin, which fits the plan's centralized admin controls and billing.